**Our team is on Claude Platform on AWS. How does the curl call for redacting a memory version look there?**

On Claude Platform on AWS, the beta redact call goes to a regional host, is signed with AWS Signature Version 4 (SigV4), and names the workspace in a header:

```bash
curl https://aws-external-anthropic.$AWS_REGION.api.aws/v1/memory_stores/$MEMORY_STORE_ID/memory_versions/$MEMORY_VERSION_ID/redact \
    -X POST \
    -H 'anthropic-version: 2026-10-21' \
    -H 'anthropic-beta: agent-memory-2026-07-22' \
    --aws-sigv4 "aws:amz:$AWS_REGION:aws-external-anthropic" \
    --user "$AWS_ACCESS_KEY_ID:$AWS_SECRET_ACCESS_KEY" \
    -H "x-amz-security-token: $AWS_SESSION_TOKEN" \
    -H "anthropic-workspace-id: $ANTHROPIC_AWS_WORKSPACE_ID"
```

The example authenticates with AWS credentials rather than an Anthropic API key: the access key ID and secret go to `--user`, and the session token goes in `x-amz-security-token`. `$MEMORY_STORE_ID` is the store holding the version (`memstore_...`), and `$MEMORY_VERSION_ID` is the history entry to redact (`memver_...`).